**Q: My Claude API response stops partway through because it hits the token cap I set. I heard there's a Cookbook trick for getting the rest. What is it?**

You're probably thinking of the Claude Cookbook notebook "Sampling responses from Claude beyond the max tokens limit," published May 8, 2024. Its technique is prefilling: you take the truncated text, send it back as an assistant message at the end of a new request, and Claude carries on from there. That yields more output than one request's `max_tokens` allows.

Check your model first. The notebook runs on `claude-haiku-4-5`, a legacy model, because Claude Haiku 4.5 is the only model that accepts this assistant-prefill continuation. Claude Opus 5.5, Claude Sonnet 5.5, Claude Fable 5.1 and Claude Haiku 5.5 reject such a request with a 400.